**`Authorization` and `anthropic-version` headers for Validate Plugin Marketplace Archive**

`Authorization` and `anthropic-version` are two headers in the example curl request for Validate Plugin Marketplace Archive, the Claude API endpoint that checks a zipped plugin marketplace. The first carries the API key as a bearer token, and the second is set to `2026-10-21`:

```bash
-H 'anthropic-version: 2026-10-21' \
-H "Authorization: Bearer $ANTHROPIC_API_KEY"
```

The credential is an Admin API key with `read:plugins` or `write:plugins` scope. Without the optional `anthropic-beta: ce-plugins-2026-09-01` header, `anthropic-version` is mandatory. Claude Enterprise organizations can use the endpoint, while Claude Console organizations and those with HIPAA readiness enabled cannot.